When exactly may a subtitle-translation tool close a job and free its worker? The developer sees the word "idle" in the event log and wonders whether it always means finished. On Claude Managed Agents it does not. A `session.status_idle` event carries a `stop_reason`, and when `stop_reason.type` is `requires_action`, the session is waiting on the client, so the loop has to keep streaming. Any other stop reason lets the loop exit, and so does a `session.status_terminated` event. With the Python SDK:

```python
with client.beta.sessions.events.stream(session_id=session.id) as stream:
    for event in stream:
        if event.type == "session.status_idle":
            if event.stop_reason.type != "requires_action":
                break
        elif event.type == "session.status_terminated":
            break
```

If the stream fails or ends before either `break` is reached, the turn is not known to be over, and the worker reconnects.